**A `0` that is only temporary, or a value nobody can locate**

Reading `0` for workspace retention during a self-hosted Claude Managed Agents restore doesn't always reveal the usual setting, because someone may have set it for a pause, an earlier restore, or a rollback; in that case record what came before. When the value can't be found at all, record `0`, except when you're certain none was ever set. Rolling back adds a trap, as older release files can be stale or lack the setting. Check `CMA_SANDBOX_WORKSPACE_KEEP` in the newer `.env`, or find `dispatcher.retentionDays` per sandbox chart release with `helm get values <release> --namespace <namespace>`.